First-shot correctness and navigating ambiguity are two separate gains of Claude Fable 5 over Claude Opus 4.8. The first applies to complex problems that are well specified: early testers reported single-pass implementations of systems that had previously taken days of iteration. The second applies to requests that leave the path open. Given a complex, multithreaded request and asked to determine the next steps, Claude Fable 5 performs well.